Every night, a script at a grocery delivery service downloads its Claude organization's event history from the beginning and throws away whatever it already has. The run gets slower each month.

Cursor-driven incremental reads of the Activity Feed in Claude Platform's Compliance API remove the re-reading. A cursor is an opaque value saved from one response and sent back on a later request. The script calls `GET https://api.anthropic.com/v1/compliance/activities` and keeps paging until `has_more` is `false`. It then saves `first_id` from that final response. On the next run it passes the saved value, unchanged, as `before_id`, and receives the activities newer than the cursor.

A backfill walks the opposite way. For that job, the script saves `last_id` and sends it as `after_id`. The Compliance Access Key or Admin API key making these calls needs the `read:compliance_activities` scope.